Clay, the sales outreach platform for RevOps and growth teams, used Claude internally for market landscape categorization. Anthropic's case study describes three steps. Clay parsed Slack messages for the URLs of relevant tools, scraped information about those tools with Claygent, its AI research agent, and used Claude to categorize that information into a Notion database.